The customer wants delivery in three weeks, and Raj, the inside sales lead at a sheet-metal plant, has to put a date on the quote today. The scheduler is out sick, and nobody has pulled the file that shows how busy the machines are.

Normally the quote-build skill in the Claude for Manufacturing plugin checks a promised date against real shop load, read from a planning export, before committing to it. With no planning export available, the check cannot run. The skill still quotes a stated lead time, but it attaches an explicit caveat in these words: "not checked against shop load". The skill's rule is never to quote a date blind, and the caveat tells Raj that the lead time has not been tested against the shop's actual workload.